**Citation tags compared: reg-gap-analysis skill, privacy-legal plugin**

Every citation in a gap analysis produced by the reg-gap-analysis skill, part of the privacy-legal plugin in Anthropic's claude-for-legal repository, is supposed to carry a tag showing where it came from. Citations drawn from model knowledge are split into three tiers instead of sharing one blanket "verify" tag. Citations of other origins are labeled by that origin.

| Tag | Origin | What it marks | Checking |
|---|---|---|---|
| `[settled]` | Model knowledge | Stable, well-known statutory and regulatory references unlikely to have changed, such as GDPR Art. 33, CCPA § 1798.100 and FTC Act § 5 | Still verify before filing, at lower priority |
| `[verify]` | Model knowledge | Real citations to specific implementing regulations, agency guidance, case holdings, thresholds, effective dates and newly enacted state statutes | Should be verified |
| `[verify-pinpoint]` | Model knowledge | Pinpoints: subsection letters, volume/page numbers, paragraph numbers, regulatory subpart references | Highest fabrication risk; always verify against a primary source |
| `[Westlaw]`, `[issuing authority site]` or the MCP tool name | Research tool | Tool-retrieved citations | Tag is kept |
| `[web search — verify]` | Web search | Citations found by searching the web | Tag is kept |
| `[user provided]` | The user | Citations the user supplied | Tag is kept |

The three tiers differ in urgency, and none of them is exempt from checking. The skill's stated reasoning is that tiering surfaces the real verification work, since "a reader who verifies everything verifies nothing." It instructs Claude never to strip the tags or collapse them.